To link Claude API traffic to individual end customers, your serving code creates one record per customer, saves the opaque identifier that comes back, attaches it to each request made for that customer, and verifies afterward that the requests have it. One condition changes the setup: when Claude is used through a cloud platform, both the organization that holds the records and the way identifiers are sent are decided by that platform. The records are user profiles, their identifiers start with `uprof_`, and the endpoint that creates them is `POST /v1/user_profiles`.